**Update Bundle Plugins request body**

Update Bundle Plugins takes exactly one body field, `plugin_ids`; including any other field returns `400`. The request is in the Claude Tag API, a beta that only Claude Enterprise organizations can access. What happens to the Bundle's plugin list depends on the value:

| Value in the JSON body | Result |
| --- | --- |
| A list of IDs | Replaces the list, ignoring repeats |
| An empty list or `null` | Clears the list |
| Left out | Changes nothing |